The `span.outcome_evaluation_*` family in Claude Managed Agents (beta) has three members, emitted only for outcome-oriented sessions, where a grader checks the agent's work against a rubric:

- `span.outcome_evaluation_start`: the grader begins evaluating one iteration loop.
- `span.outcome_evaluation_ongoing`: a heartbeat while the grader runs.
- `span.outcome_evaluation_end`: the evaluation cycle is over.

These events describe the grader's side. What the agent itself does toward the outcome, such as messages and tool use, arrives on the same stream as `agent.*` events.